**Q: On my work account Claude Code won't even launch, and the error talks about models. Can my company's configuration really stop it from starting?**

Yes. An organization's managed settings can restrict models in a way that makes Claude Code refuse to start. Two messages cover it, and both open with `Claude Code can't start:`.

```
Claude Code can't start: your organization's managed settings block the default model
Claude Code can't start: your organization allows only the models listed in "availableModels"
```

The first means that the managed settings block the default model. The second means that your organization permits only the models named in the `availableModels` setting. In each case the restriction comes from your organization.